`Anthropic.MessageParam`, `Anthropic.Message` and `Anthropic.Tool` are examples of the types that the Claude TypeScript SDK (`@anthropic-ai/sdk`) exports for API data. Use these and the SDK's other types for every Claude API data structure in a codebase. Writing a local interface that duplicates one of them is the practice to avoid.

```typescript
import Anthropic from "@anthropic-ai/sdk";

const messages: Anthropic.MessageParam[] = [
  { role: "user", content: "My name is Alice." },
];
```